Choosing between the 5-minute and 1-hour TTL (time-to-live, the lifetime of a cache entry) in Claude prompt caching comes down to the start-to-start gap. That gap is the time from the start of one request to the start of the next request sharing the same prefix. Under 5 minutes, use the 5-minute TTL. From 5 to 60 minutes, use the 1-hour TTL, although Claude Fable 5.2, Claude Fable 5.1 and their Mythos counterparts usually do better with a keep-alive request. Past an hour, neither setting helps directly.